**Where to take each request when Claude runs on Google Cloud (Google managed)**

Many operational questions about Claude Models on Google Cloud (Google managed), the offering that Google operates within Agent Platform, have a specific destination. This directory lists them.

| What you need | Where it goes |
| --- | --- |
| A higher rate limit or quota | Google Cloud, which manages both. Its "Quotas for Anthropic Claude models" page explains how to request an increase. |
| A price | Google Cloud's Generative AI pricing page. The endpoint type (global, multi-region, or regional) also affects what you pay. |
| An invoice | Google Cloud, which bills you for this usage. |
| Data handling details | Google Cloud governs them. Read "Agent Platform and zero data retention". |
| Zero data retention for Claude Opus 5.6 | Your Google Cloud or Anthropic account team. Leave data sharing off. |
| Data sharing in a project protected by VPC Service Controls | A support case with Google Cloud, because VPC Service Controls blocks data sharing by default. |
| A Covered Model other than Claude Opus 5.6 | That model's page, reached from Google Cloud's "Anthropic's Claude on Google Cloud models". Following its steps to enable the model meets the 30-day retention requirement. |

Data sharing is the setting that gives Anthropic access to your prompts to Claude Opus 5.6 and to the model's responses. While it is off, calls to Claude Opus 5.6 fail with a 403 error, and the message contains `requires data sharing`. Projects that are approved to use the model with zero data retention are exempt from that error. A team that needs zero data retention should therefore take the 403 to its account team instead of clearing it by turning sharing on.